**Q: If one of my exports didn't arrive overnight, will morning-plant-pulse just mention it in small print at the bottom of the dashboard?**

It won't. The Operations Command Center from the Claude for Manufacturing plugin's morning-plant-pulse skill reports this in its freshness banner, which is never a footnote. The banner sits directly under any safety block on the Today panel, and it is the first item when there is no safety block.

A missing or stale export takes the banner's first row, marked with a `--critical` or `--warn` pill. If the day was stored with `data_complete: false`, the banner says so in one sentence, such as: *"Downtime export did not land. Availability, OEE and downtime are not computed for Aug 31."*